Claude Opus 4.7, Claude Opus 4.6 and Claude Sonnet 4.6 share the same availability for on-demand compaction across Google Cloud and Microsoft Foundry. All three support it on Claude Models on Google Cloud, whether Anthropic managed or Google managed, and on Microsoft Foundry (hosted on Anthropic). None of them is listed for Microsoft Foundry (hosted on Azure). The feature is a Messages API beta, sent with `compact-2026-09-04`, that lets the application decide when Claude summarizes the conversation.